**The Opening Blocks of a Differentiated Science Lesson Plan**

Anthropic's `k12-lesson-differentiation` skill, published in the GitHub repository anthropics/k12-teacher-skills, includes a science reference file with a template for one integrated teacher plan that serves Below, At and Above tiers. Four blocks come before any lesson phase.

The header quotes the Performance Expectation (PE), the standard being taught, word for word. It also gives grade, duration and a one-sentence anchoring phenomenon. A learner-needs line follows. If the teacher named specific needs, they are described there. Otherwise the line reads "UDL defaults applied — CER sentence supports and vocabulary support across all tiers." UDL is Universal Design for Learning, and CER stands for claim, evidence, reasoning.

Next is the Learning Objective, a single statement that covers every tier. When use of the OpenSciEd curriculum is confirmed, it takes the form "Students will figure out [DCI element] by using [SEP] to make sense of [phenomenon]."

The Three-Dimensional Map names the science and engineering practices (SEPs) and crosscutting concepts (CCCs), each with a gist of ten words or fewer, and states the disciplinary core idea (DCI) briefly. Two more entries, each a code plus a gist of at most ten words, anchor the tiers: a conceptual prerequisite that grounds the Below scaffolds and a Forward PE that grounds the Above extension. A density rule forbids re-pasting full standard text here, so the PE appears verbatim exactly once, in the header.

Tier Grouping ends the opening. Each tier gets one bullet of up to 15 words giving its placement signal. One sentence then states the evidence basis, either a prior CER exit ticket or "Default profile applied — no FA data available," where FA means formative assessment. A note adds that assignments are revisable and should be revisited after the formative check.